An administrator at a home-care agency gets a request from a developer: let their Claude API application pass information to a scheduling vendor's server. The agency's API organization is HIPAA-ready under Anthropic's Business Associate Agreement (BAA), and the developer assumes that anything that works there must fall within the agreement.

The feature involved is External MCP, and the assumption is wrong. A HIPAA-ready Claude API organization can use External MCP, but Anthropic's BAA does not cover data sent to third parties through it. Being available and being covered are separate statuses here. By enabling the feature, the administrator takes on responsibility for making sure the agency's workforce uses it in compliance with applicable legal obligations. Before saying yes, she should treat the flow to the scheduling vendor as sitting outside Anthropic's BAA.